A client service associate searches the custodian for a client named Daniel Reyes and gets back an account that belongs to Daniel's elderly father. Daniel's name is on the record, yet the associate is fairly sure the money isn't his.

Anthropic's Claude for Financial Advisors plugin anticipates this in its rules for account-only systems, such as custodians, under the heading line "A name on an account is not always an owner." Owner records can list people who have authority over an account without owning it. An agent under a power of attorney is one example, and a view-only contact is another. A search by name finds these people along with the true owners, which explains how the father's account surfaced. A hit on a household member's name therefore shows only that the person appears on the record, not that the account is theirs.